**If a Claude Enterprise custom role has `capability_access_all`, can I treat it as full access, with models and admin settings included?**

No, "all" here refers to product features. In the permission list that the Admin API returns for a custom role, `capability_access_all` (every product feature) and `capability_access_all_ga` (every feature without a beta or research preview label) are blanket grants, each shown as a single row. Three things fall outside both of them:

- model access
- admin-panel permissions, which start with the `permission_` prefix
- `inference_hooks_inspection`

A role has `inference_hooks_inspection` only if a row explicitly names it. An audit script reading `GET /v1/organizations/rbac_roles/{rbac_role_id}/permissions` therefore shouldn't infer any of the three from a blanket row.